**`AnthropicGoogleCloud`: sending a first request**

`AnthropicGoogleCloud` is the Anthropic Python SDK client for Claude Models on Google Cloud (Anthropic managed). It resolves your Google credentials itself, so this example passes nothing to the constructor. Run it in a terminal where `ANTHROPIC_GOOGLE_CLOUD_PROJECT` and `ANTHROPIC_GOOGLE_CLOUD_WORKSPACE_ID` are set.

```python
from anthropic import AnthropicGoogleCloud

client = AnthropicGoogleCloud()
message = client.messages.create(
    model="claude-opus-5-5",
    max_tokens=1024,
    messages=[{
        "role": "user",
        "content": "Hello, Claude",
    }],
)
print(message)
```

The whole message prints to the terminal, and Claude's reply is in its `content`.